**Q: After updating Claude Code to 2.1.232 on Windows, auto mode keeps asking me to approve plain commands like the one below. Is this just how permissions work from here on?**

```bash
cd <dir> && <command> > file
```

No, that was a regression in 2.1.232. Claude Code 2.1.233 (August 14, 2026) fixed it on Windows, so auto mode no longer stopped repeatedly for manual approval on ordinary Bash commands of that shape.

The same release also reverted two Bash permission changes from 2.1.232: the one for Cygwin-style symlinks on Windows and the one for input redirections (`< file`). At the time, a narrower version of those changes was announced for a later release. Updating from 2.1.232 to 2.1.233 brings both the fix and the reverts.